**My rollout plan for Claude Enterprise says "upload key at 9:00, announce coverage at 9:05." Any problem with that?**

Five minutes is too optimistic. A customer-managed encryption key (CMEK) on Claude Enterprise can need as long as a day after it's added before it takes effect. Anything written before that point counts as existing data and is encrypted with Anthropic's key, not yours. Leave a full day between adding the key and telling people their new work is covered. Search follows the same timing: chats and project files are indexed under your key only when they're added or updated after the key has taken effect.